"Which file do I actually point the schema update at?" asked a student who was working through the email-agent demo in the anthropics/claude-agent-sdk-demos repository. He had a SQL script ready but no idea where the stored emails lived.

In the email-agent demo, the emails sit in an SQLite database at `database/emails.db`. Migrations, the SQL scripts that change the database schema, are applied to that file. Every supported way of running a migration uses the same path. With the SQLite CLI it is the first argument:

```bash
sqlite3 database/emails.db < database/migrations/add-imap-uid.sql
```

In TypeScript with Bun's SQLite module, the path is passed when the database is opened:

```typescript
import { Database } from "bun:sqlite";

const db = new Database("database/emails.db");
```